**Empty summary after streaming, though the call succeeded**

*My code skips `content_block_start` because it's normally just a marker, and collects the real text afterwards. With compaction I end up with nothing saved. What am I missing?*

You're discarding the event that has the data. When an on-demand compaction request (beta on the Claude API, header `compact-2026-09-04`) is streamed, the `compaction` block arrives whole inside one `content_block_start` event. A `content_block_stop` event comes next. No `content_block_delta` events are sent at all, so a handler that only accumulates deltas collects nothing. Read the complete block from the start event and store it unchanged for later requests. Your handler should also tolerate `ping` events, which can arrive before the start event or between the start and the stop.